Nevis, an AI platform for wealth management, had Claude powering real operations within days, according to Anthropic's case study. The Nevis team uses Pydantic AI for its meeting intelligence products, which made the integration straightforward. For search and document analysis across client data and communications, the team works directly with the Anthropic API through the Python module.